A lead engineer at a logistics firm has a house rule: nothing still in beta goes into the production codebase. Months ago he blocked a proposal to upload documents to Claude and reuse packaged instructions, and the team now asks whether the objection still stands.

For the Anthropic TypeScript SDK, the answer changed with version 0.119.0, released on 2026-08-19. That release marked the Files API and the Skills API as generally available (GA). His team can therefore set 0.119.0 or later as its version requirement. The non-beta namespaces are `client.files` and `client.skills`; from version 0.122.0 (2026-08-27), `client.beta.files` and `client.beta.skills` returned the same shapes with `Beta`-prefixed type names.

Version 0.119.0 also added two toolsets: one for computer use and one for browser use.